Halfway through a refactor in her terminal, Amara realises the change touches thirty files and she wants to look at the edits in a window. Her first idea is to open the Claude Desktop app and explain the whole task again from the beginning.

Claude Code has a command for this handoff. In the running terminal session, she types:

```text
/desktop
```

What happens next depends on how she is signed in. With a Claude subscription, Claude Code saves the session, opens it in the desktop app, and exits, so the work carries on in Desktop. With a Claude Console account or an API key, Claude Code first asks what to open in the app, such as a copy of the session or a new session. The command has platform, version, and sign-in limits, and it isn't available on third-party providers.